Claude in Chrome is the right choice whenever the context that a user wants to give Claude lives on the web. The rule applies especially to a browser-based tool that has no connector, that is, no direct link between Claude and the tool. Internal dashboards, vendor portals, web apps behind a login and multi-tab research all fit this pattern. In each case Claude reads and acts on the pages in the Chrome browser, using the user's signed-in session where a login is needed.